**Our rebalance review from the Claude for Financial Advisors plugin shows the proposed allocation beating the current one. Can I tell the client that's what the new mix will earn?**

The template does not support that reading. In the portfolio-rebalance-review drift-analysis template of Anthropic's Claude for Financial Advisors plugin, the current-against-proposed performance comparison is described this way: "This is how the proposed allocation would have behaved over a period that has already happened, not a claim about how it will behave." The figure looks backward over the history both books share, and the template makes no statement about future returns. The document is also marked "For internal use", and its footer says to run client-facing excerpts through /compliance before sharing.